**Adding more tools without rewriting my Claude API loop**

*Every time I give Claude a new tool, I end up editing my main conversation loop, and it's getting messy. Is there a cleaner layout?*

Move the choice of tool into a routing function that maps each tool name to its Python implementation:

```python
def run_tool(tool_name, tool_input):
    if tool_name == "get_current_datetime":
        return get_current_datetime(**tool_input)
    elif tool_name == "another_tool":
        return another_tool(**tool_input)
    # Add more tools as needed
```

The name and input come from Claude's tool use block, its request to run a tool. The `**tool_input` syntax unpacks that input into keyword arguments for your function. With routing handled here, dispatching to a new tool takes another `elif` branch, and the core conversation logic stays as it is.